Claude Fable 5.2 has the highest base price of four Claude models that share the same token limits. Per million tokens, input and output cost $8 / $40 on Claude Fable 5.2, $4 / $20 on Claude Opus 5.6, $2 / $10 on Claude Sonnet 5.6, and from $0.10 / $0.50 on Claude Haiku 5.5. Each of the four offers a 1M-token context window and a 128K maximum output on the synchronous Messages API.